**Link to the Mythos 5.1 safety evals? Searching for a Mythos-only system card gets me nowhere.**

Search under both model names. The safety evaluations for Claude Mythos 5.1 are published in a joint system card that also covers Claude Fable 5.1:

https://www.anthropic.com/claude-fable-5-1-mythos-5-1-system-card

Claude Mythos 5.1 is the same model as Claude Fable 5.1, with the same specifications and pricing. What sets it apart is access: Claude Mythos 5.1 is available only to organizations verified through Anthropic's verification programs, such as the Cyber Verification Program. Check the version numbers when you cite the document, since this card is the one for the 5.1 models and Claude Mythos 5.2 is now the current Mythos model.